An events company runs day-long workshops over Zoom and asks its developer, Ingrid, to leave the lunch break out of the saved video and pick up again afterwards. The Zoom plugin in anthropics/knowledge-work-plugins covers this in its Windows Meeting SDK example with two methods on `IMeetingRecordingController`, the interface that controls local recording: `PauseRecording()` and `ResumeRecording()`.

```cpp
void pauseRecording() {
    if (!g_recordController) return;
    SDKError err = g_recordController->PauseRecording();
    if (err == SDKERR_SUCCESS) {
        std::cout << "Recording paused" << std::endl;
    }
}

void resumeRecording() {
    if (!g_recordController) return;
    SDKError err = g_recordController->ResumeRecording();
    if (err == SDKERR_SUCCESS) {
        std::cout << "Recording resumed" << std::endl;
    }
}
```

Neither method takes an argument. Each returns an `SDKError`, which the example compares with `SDKERR_SUCCESS` before reporting the change. Ingrid can call the first function when the break begins and the second when attendees return.